A history teacher plans to project a photograph at the start of class and wonders where it should be mentioned: on the handout, in his own notes, or both. He also dislikes handouts that end with leftover lines inviting him to ask an assistant for more.

The `k12-lesson-plan-creation` skill for Claude for Teachers, found in the anthropics/k12-teacher-skills repository, settles both points in its output contract. Anything the teacher displays, whether a video, a photo or a projected image, lives in the lesson plan. It is named in the Materials list and in the script of the phase that uses it. A student page carries only what is printed on it. Offers and pointers to the chat conversation stay out of the documents entirely, since every document is finished prose that a teacher hands out or works from.